A paralegal has found a termination clause in the extracted text of a long agreement and needs to cite where it sits in the original document.

If the text came from the doc-extract skill in Anthropic's Claude for Healthcare plugin, the location is already in it. For paged formats, the `text` field of the skill's JSON output is page-anchored: markers of the form `=== [page N] ===` appear between pages, with N standing for the page number. The paralegal uses those markers around the clause to identify its page.

The output also has a `pages` field, which is present only when page markers exist:

```json
{ "text": "...", "method": "liteparse | pdftotext | rtf-to-text | passthrough", "pages": 12 }
```

Output without markers carries no `pages` field, so anyone parsing the JSON should not assume it is always there.